# Stay on Claude Sonnet 5 or Move to Claude Sonnet 5.6? A Decision Guide

Teams running production traffic on Claude Sonnet 5 (`claude-sonnet-5` on the Claude API) have a choice to make but no immediate deadline. The model was released on June 30, 2026, and its status is now Active (legacy). It still serves requests, and it will retire no sooner than June 30, 2027. Anthropic suggests considering a migration to Claude Sonnet 5.6, the current Sonnet model.

**What stays the same if you move.** Both models offer a 1M-token context window and 128K tokens of maximum output, and both cost $2 per million input tokens and $10 per million output tokens.

**Reasons to move soon:**

- *You need more recent knowledge.* A reliable knowledge cutoff is the date through which a model's knowledge is most extensive and reliable. Claude Sonnet 5 has January 2026 for this cutoff and for its training data cutoff. The knowledge cutoff of Claude Sonnet 5.6 is October 2026.
- *You read from the prompt cache heavily.* Cache reads cost 5% of the base input price on Claude Sonnet 5.6 and 10% on Claude Sonnet 5.

**Differences to test first:**

- *Thinking.* With adaptive thinking, the model decides how much to think, steered by the `effort` parameter. It is on by default on Claude Sonnet 5 and always on for Claude Sonnet 5.6.
- *Effort default.* On the Claude API, a request that omits `effort` runs at `high` on Claude Sonnet 5 but at `medium` on Claude Sonnet 5.6. If your workload has been relying on the default, choose a level deliberately before switching.

**Staying for now** is a supported option while those tests run, because Claude Sonnet 5 remains available.